`*net.OpError` may be wrapped inside the `*url.Error` found when the Anthropic Go SDK can't connect. Neither type is `*anthropic.Error`, which the SDK returns for non-success status codes from the Claude API. Errors that don't come from the API have other types, and a failed connection is one example. Use `errors.As` to find the `*url.Error`, and treat the inner `*net.OpError` as possible rather than guaranteed.

```go
var urlErr *url.Error
if errors.As(err, &urlErr) {
	fmt.Println("url error:", urlErr)
	var opErr *net.OpError
	if errors.As(err, &opErr) {
		fmt.Println("network error:", opErr)
	}
}
```